**Picking a Helm version before installing Managed Agents on GKE**

A successful first install does not prove that the Helm client in use is a safe choice for self-hosted Claude Managed Agents. One combination installs the sandbox chart and can then have a later `helm upgrade` refused, which matters because changes to `cma-values.yaml` on an existing install are applied with that command. It arises on Google Kubernetes Engine clusters running 1.36.3-gke.1767000 or a newer version. The Helm releases to stay away from on those clusters are 4.0.0 through 4.1.0.